An escape room designer's puzzle research agent sticks to a short list of history and cipher sites. It runs on Managed Agents through the Claude API, and the developer hopes that redeploying on another cloud will get a non-beta version of the site limit and let the extra header go.

Changing platforms does not do that. Web domain restrictions in Managed Agents are listed on the Claude API, Claude Platform on AWS, and Claude Models on Google Cloud (Anthropic managed), and the status is Beta on every one of them, for all models. The required beta header is the same throughout: `managed-agents-2026-04-01`. The developer keeps sending it, along with `allowed_domains` on the agent toolset's `web_search` and `web_fetch` entries.

Available status for this feature comes from the Messages API, where `allowed_domains` or `blocked_domains` is set on the tool in the request.